Two outcomes are worth telling apart when member settings and driver code disagree in the beta browser toolset of Anthropic's Python and TypeScript SDKs. A refused call, stopped by the SDK before your code runs, means Claude called a member (browser operation) that is disabled. A configuration error means a member such as `read_console` was turned on although the driver class lacks it and doesn't override `execute`. Both trace back to the `enabled` values in `configs`.

```typescript
// MyBrowser, your driver, implements read_console; calls to navigate are refused
const browser = new MyBrowser(backend, {
  configs: { read_console: { enabled: true }, navigate: { enabled: false } }
});
```